**My lockfile pins the Anthropic Python SDK at 0.x. Is unpinning to 1.x a routine update?**

*I normally take new releases without reading anything, but the first digit changes this time.*

Don't handle this one as routine. Going from a 0.x release of the Anthropic Python SDK to 1.x crosses a major version, and the move comes with breaking changes. Anthropic documents them in `MIGRATION.md`, on the `main` branch of the `anthropics/anthropic-sdk-python` repository on GitHub:

```
https://github.com/anthropics/anthropic-sdk-python/blob/main/MIGRATION.md
```

Read that guide before you change the pin, and compare each breaking change it lists with the code in your project that calls the Claude API through the Python SDK.